Claude Opus 4.7 can behave differently, and use a different number of tokens, depending on how a coding agent is deployed, according to Anthropic's April 2026 guidance for Claude Code. One style is autonomous and asynchronous, with a single user turn. The other is interactive and synchronous, with multiple user turns. In the interactive style, Opus 4.7 reasons more after each user turn. Anthropic says this improves coherence, instruction following and coding quality over long sessions, but it also tends to consume more tokens.